Step one in running Claude Managed Agents tools on infrastructure you control is registering an environment of the self-hosted type. That step yields an ID shaped like `env_...`, and sessions pass it as `environment_id=env_...` with no difference from the cloud case. In Python, the Anthropic SDK does this with a name and a one-field config:

```python
client = anthropic.Anthropic()

environment = client.beta.environments.create(
    name="self-hosted", config={"type": "self_hosted"}
)
```

The method responsible is `client.beta.environments.create`, in the SDK's beta namespace.